**Q: Which skill in Claude's Lucid plugin handles everyday stuff like finding a doc, summarizing it, or sharing it?**

The one named simply `lucid`. Within the Lucid plugin for Claude, that skill is for working on Lucidchart or Lucidspark tasks. Its description in the Claude marketplace lists searching or listing documents, fetching or summarizing content, creating or editing diagrams, exporting, sharing and commenting. Working with Lucid IDs and URLs also falls under it. Finding a document, summarizing it and sharing it are therefore all covered by the same skill.